Whole-company revenue of USD 971,794 from QuickBooks and online-store revenue of USD 23,653 from Shopify can both be right for the same quarter, yet computing ad return on the company total makes a real 4.7× campaign report 194×. To prevent errors like this example, Claude asks two questions before handing a value from one skill to another: what did it measure, and does the receiving skill measure the same thing? If the two differ, the value is passed along labelled as context and kept out of any arithmetic. Both the example and the rule come from the chain-seams guide in Anthropic's Small Business plugin.